An analyst at a retail chain built a Claude plugin for herself and keeps it in her personal plugin marketplace. The workspace administrator wants to look at its files before recommending it to her team, but claude.ai's admin settings do not display all of them. Anthropic's Plugins API, for Claude Enterprise organizations, reaches further. Its Download Plugin Version Archive endpoint, `GET /v1/organizations/plugins/{plugin_id}/versions/{version}/content`, returns the version's `.zip` archive.

All three read scopes that the endpoint accepts can download plugins from members' personal marketplaces, including files hidden from claude.ai's admin settings: `read:plugins` and `read:org_audit` on an Admin API key, and `read:compliance_org_data` on a Compliance Access Key (accepted only while the Compliance API is enabled). Whoever holds such a key has that reach over members' personal plugin files.